**Version strings with the MCP Registry's strongest recommendation**

`1.0.0`, `2.1.3-alpha`, `1.0.0-beta.1` and `3.0.0-rc.2` are all examples of the formats most strongly recommended for the version string of a published Model Context Protocol (MCP) server. The MCP Registry, currently in preview, allows other formats too, such as `v1.0`, without recommending them. The first of the four examples is classed as a semantic version, and the remaining three are semantic prereleases.